**Q: Which of Claude's outputs are worth saving before a fine-tuning run for legal summaries? I was going to keep the best ones.**

Save the weak ones instead. Fine-tuning, meaning training Claude on your own dataset, begins with identifying errors: you collect instances where Claude's summaries are inadequate. Typical candidates are a summary that leaves out a critical legal detail, one that misunderstands the context of the document, and one that uses inappropriate legal terminology. A sublease summary that omits the termination terms would qualify as the first kind. These failures become the raw material for the training dataset, where each is matched with a corrected summary. Note that fine-tuning Claude is currently only available through Amazon Bedrock.